While reviewing a prototype of an invoice screen, Beatriz, a product designer at an accounting startup, decides the company's date picker needs a "Clear" option. The picker on the canvas is the one from the company's own component library, and she wonders how to alter it.

In Claude Design, a product's real components appear on the artboard (the frame holding a screen on the canvas) exactly as they are in the code. To change one of these components, she asks Claude. Beatriz can write in the conversation beside the canvas, "Add a Clear option to the date picker on the invoice screen."

This guidance holds for both ways of matching a product: a design system set up in Claude, or a Claude Code session inside the repository.